Rafael's inventory tool for a garden centre has two code paths for bad input. One handles what he calls wrong arguments and another handles wrong data, and he keeps guessing which path a new check belongs to.

Model Context Protocol (MCP) proposal SEP-1303 (created 2025-08-05, Final) removes the need for that choice through two changes. It takes the "invalid argument" category out of Protocol Errors, the standard JSON-RPC errors caught by the MCP client. It then uses Tool Execution Errors, tool results with `isError: true`, for all tool argument validation failures, merging `invalid argument` and `invalid input data` under a new `input validation errors` category.

Rafael can collapse both paths into one that returns a tool result with `isError: true` and an explanatory text, which the model receives. SEP-1303 does not reflect later protocol changes, so the current MCP specification remains authoritative.